When a wedding-planning app drafts a toast, no vendor lookup is needed. To save money on those requests, the developer keeps sending the vendor function but switches calling off, then notices that the fixed overhead hasn't moved.

The overhead is the tool use system prompt, which the Claude API includes automatically when a request uses `tools`. As long as at least one tool is provided, `tool_choice` `none` carries the same token count as `auto`. On Claude Opus 4.8, for instance, both settings add 290 tokens. The only stated case of 0 additional system prompt tokens is a tool choice of `none` with no `tools` provided. For toast requests, the developer should therefore leave the vendor definition out entirely. Doing so also removes the tokens for its name, description and schema, which count as input whenever they appear in `tools`.